A `tool_result` entry answers one `tool_use` block on the Claude API, matched by setting `tool_use_id` to `block.id`. In a manual Python loop, every block of a turn that stopped with `tool_use` gets an entry, and rejected calls add `"is_error": True`. The entries travel together in a single user message, appended after the assistant turn's `response.content`. In the code, `run_tool` is the application's function and `args` is the validated input.

```python
tool_results = []
for block in tool_uses:
    args = block.input  # validate before running
    tool_results.append({"type": "tool_result", "tool_use_id": block.id,
                         "content": run_tool(block.name, args)})
messages.append({"role": "assistant", "content": response.content})
messages.append({"role": "user", "content": tool_results})
```